The head of a small protein lab must decide whether GPU time for re-predicting every design is worth it, given that her team already ranks binders by computed binding energy.

The evidence collected in the thresholds reference of Anthropic's binder-gauntlet skill favours adding AlphaFold2 (AF2) filtering. Bennett et al. (Nat Commun 2023) found that AF2 filtering would retrospectively have raised binder design success nearly 10-fold. Two prospective AF2-filtered libraries had 8- and 30-fold higher success than physics-filtered ones. Watson et al. (2023), the RFdiffusion paper, attribute one of RFdiffusion's two orders of magnitude to AF2-type confidence filtering.

Her current physics score still has value. Bennett found that Rosetta ddG "remains an effective filter", although it discriminated worse than AF2's predicted aligned error (pAE). The reference sums up the gain as roughly an order of magnitude in wet-lab success over physics-only filtering.